**Cumulative token counts in the beta Messages API**

Four cumulative token totals are reported together in the Claude Platform's beta Messages API. Input tokens used appear in `input_tokens`, those used to create the cache entry in `cache_creation_input_tokens`, and those read from the cache in `cache_read_input_tokens`; each may be null and otherwise has a minimum of 0. Output tokens used appear in `output_tokens`, typed as a plain number. Alongside these sit a nullable per-iteration breakdown, `iterations`, and a nullable count of server tool requests, `server_tool_use`. The object carrying them all is `BetaMessageDeltaUsage`.

```
iterations: BetaIterationsUsage or null
server_tool_use: BetaServerToolUsage or null
```